**Q: How do I stop developers from connecting random MCP servers to Claude Code across our company?**

Use Claude Code managed settings. `allowedMcpServers` permits only approved MCP servers, matched by name, command or URL pattern, and `deniedMcpServers` blocks specific ones. To make the managed allowlist the only allowlist that counts, set `allowManagedMcpServersOnly` to `true`:

```json
{
  "allowedMcpServers": [{"serverName": "github"}],
  "deniedMcpServers": [{"serverName": "filesystem"}],
  "allowManagedMcpServersOnly": true
}
```

This configuration approves the `github` server and blocks `filesystem`. With `allowManagedMcpServersOnly` on, only the managed allowlist applies, but deny lists still merge from all settings levels, so a block added elsewhere keeps taking effect.